**Got `schema_enforcement_failed` as the stop reason on a request with strict tools. Can I run the calls that look fine?**

No. Throw the whole response away and execute none of its tool calls, including the ones that seem valid. Strict tool use in the Claude API, enabled with `strict: true` on a tool definition, holds Claude's tool inputs to the tool's `input_schema`. A call can still fail to match that schema or name a client tool missing from the request, and in rare cases the response then stops with `schema_enforcement_failed`. The promise of conforming `input` and a valid `name` applies when the stop reason is `tool_use`, so check the stop reason before dispatching anything to your functions.